**Headers for `GET /v1/agents`?**

The example requests for List Agents, the Claude API endpoint that lists agents in the Managed Agents beta, send two Anthropic headers alongside authentication:

```bash
-H 'anthropic-version: 2026-10-21'
-H 'anthropic-beta: managed-agents-2026-04-01'
```

The same two values appear in the examples for the Claude API, Claude Platform on AWS, and Google Cloud (Anthropic managed). Three headers are defined for the endpoint, and all three are marked optional: `anthropic-version` (a string), `anthropic-beta` (an array of `AnthropicBeta` values), and `anthropic-workspace-id` (a string). Among the examples, only the Claude Platform on AWS request sends `anthropic-workspace-id`.